A vendor has just released a fix for a critical flaw in the customer portal that an IT lead at a logistics firm runs on the public internet, and she needs a deadline to give her team. Anthropic's post "Seven security projects for defenders to start now" (December 18, 2026) sets two targets. Critical flaws in internet-facing systems should be patched within 24 hours of the patch's release. Other vulnerabilities that are exploited or reachable should be patched within days. Her portal falls under the 24-hour target. If the patch can't be installed that quickly, she may have another route, because the post notes that a patch isn't the only way to get there. A configuration or security posture change can sometimes mitigate a vulnerability on its own, though the post says "sometimes" and not always.